The program requirements for Enterprise Frontier Safeguards (EFS, in beta) are something a company confirms when it turns EFS on, in the same step where it accepts the terms in Anthropic's Verification Portal. Meeting them can take time. A company that applied from a vendor's link and plans to use EFS should therefore begin preparing for them while the application is still under review, without waiting for the decision email.